**Questions and answers about Glean in the Claude Marketplace**

**What does Glean connect?**
By its own account in the Claude Marketplace, Glean connects company knowledge, people, decisions and workflows across systems. The listing says this gives both employees and AI agents the context they need to get work done.

**What is the Enterprise Graph?**
The Enterprise Graph is the Glean component that ties company knowledge to the people, projects and decisions behind that knowledge. Glean's listing credits it with "helping Claude understand how work gets done."

**If Glean connects many systems, what happens to access limits?**
Glean says it respects and enforces existing source permissions, the permissions already set in the systems that hold the information. The stated result is that information stays within the access boundaries the organization has set.

**What does Glean Protect add?**
Glean Protect contributes two things beyond permission enforcement: detection of sensitive content, and AI security controls. The listing places it, together with source permissions, under the heading "Keep AI within guardrails."

**Where can an organization buy Glean?**
Glean can be bought through the Claude Marketplace.

**Can an existing agreement with Anthropic count toward it?**
Yes. An organization that has an existing Anthropic commitment can apply it to a Glean purchase in the Claude Marketplace, and the listing suggests contacting the team to find the right path for the organization.